**How do I tell whether the executor has consulted the advisor yet? I'm looking for a `tool_use` block and finding nothing.**

You're checking the wrong block type. The beta advisor tool, which lets an executor model consult a stronger advisor model, runs server-side, so its calls appear in the Messages API response content as `server_tool_use` blocks named `advisor`. Initialize `advisor_called = False` before your agent loop, then update it after each response. With the Python SDK:

```python
advisor_called = advisor_called or any(
    block.type == "server_tool_use" and block.name == "advisor"
    for block in response.content
)
```

The `advisor_called or` part carries the flag across turns. Once any response has included an advisor call, the flag stays true, so your loop won't send a reminder to an executor that has already consulted.